**After Done: what is protected and whom to notify on Claude Enterprise**

Data written from this point forward falls under your Azure Key Vault key once Claude Enterprise has accepted it and you've clicked **Done**. The next job is communication. Because certain features have now been turned off or changed for everybody in the organization, let your users know which ones are different. These are the closing steps of adding a customer-managed encryption key (CMEK), an action that can't be reversed.